**Create Federation Issuer: which errors it can return**

Create Federation Issuer (`POST /v1/organizations/federation_issuers`) is the Claude API method that registers an OIDC issuer for workload identity federation, and its errors come from two groups. One group has a single member, the endpoint-specific code `sandbox_egress_restricted` (HTTP status 403). The other group is the Claude API's general HTTP errors, which any method can return, this one included.